# Code review: a setup note for sandboxing Claude Code

A teammate proposed these notes for running Claude Code through the sandbox runtime (`@anthropic-ai/sandbox-runtime`, a beta research preview) with a third-party model provider:

```bash
# npm global prefix is inside the project directory
npm install -g @anthropic-ai/sandbox-runtime
# Writable: project, ~/.claude, ~/.claude.json, runtime dir
# Domains: provider endpoint only
srt claude
```

**Install location.** The commands are right, and `srt claude` should run from the project directory once the settings file exists. The prefix is wrong. The global install belongs under a prefix outside every path you allow writes to, and the project directory is writable. The same `srt` command can also wrap standalone MCP servers or helper processes if we need that later.

**Domains.** Allowing only the provider's endpoint is too narrow. Add `claude.ai` and `platform.claude.com` for OAuth sign-in and token refresh. Also keep `api.anthropic.com`: on a third-party provider the WebFetch domain safety check still calls it by default, unless `skipWebFetchPreflight: true` is set.

**Built-in protection.** Some risky writes are already blocked at the project root without configuration: `.git/hooks`, `.mcp.json`, `.claude/commands`, `.claude/agents`, shell startup files, and `.git/config` unless someone sets `filesystem.allowGitConfig: true`.

**Missing denies.** That list does not cover everything. The writable paths above still contain other locations from which Claude Code loads configuration. A sandboxed session able to write there can plant hooks, permission rules, or MCP servers that run unsandboxed at the next launch of Claude Code. Please add those locations to `denyWrite`. Because `denyWrite` takes precedence over `allowWrite`, the denies hold inside the broader grants.